**Message order for a system message after `tool_result`**

A system message added in a Claude API tool loop comes third, behind the assistant turn and the tool results:

```json
[
  {
    "role": "assistant",
    "content": [
      { "type": "thinking", "thinking": "", "signature": "..." },
      { "type": "tool_use", "id": "toolu_01", "name": "run_tests", "input": { "path": "tests/" } }
    ]
  },
  {
    "role": "user",
    "content": [
      { "type": "tool_result", "tool_use_id": "toolu_01", "content": "2 failed, 48 passed" }
    ]
  },
  { "role": "system", "content": "Plan mode is off. You can edit files." }
]
```

On preserved thinking models such as Claude Opus 5.6, the empty-text thinking block goes back unchanged. The model must accept system messages, and breaking the placement rules gets a 400 error.